**Q: What does proper error handling look like for schema-validated output in the TypeScript Claude Agent SDK? My loop currently assumes everything works.**

Wrap the `query()` loop in `try/catch` and split result messages into three branches. Use the data only when the subtype is `success`, `is_error` is false, and `structured_output` exists. Give `error_max_structured_output_retries` its own branch. Everything else is a run that ended with an error or without structured output.

```typescript
import { query } from "@anthropic-ai/claude-agent-sdk";

const schema = {
  type: "object",
  properties: { name: { type: "string" }, email: { type: "string" } },
  required: ["name"]
};

try {
  for await (const msg of query({
    prompt: "Extract contact info from the document",
    options: { outputFormat: { type: "json_schema", schema } }
  })) {
    if (msg.type === "result") {
      if (msg.subtype === "success" && !msg.is_error && msg.structured_output) {
        console.log(msg.structured_output);
      } else if (msg.subtype === "error_max_structured_output_retries") {
        console.error("Could not produce valid output");
      } else {
        console.error("Run ended with an error or without a structured output");
      }
    }
  }
} catch (error) {
  console.log(`Session ended with an error: ${error}`);
}
```

The `catch` is needed because a single-shot `query()` throws after yielding an error result.